**Run setup again: when it comes before certificate renewal**

Running setup again is the first renewal step for a Claude Enterprise MCP tunnel whose server certificate comes from the setup component, and it's needed only if the last setup run failed. Docker Compose installs have an even earlier check. When the whole `data/` directory has been lost, create the data directory again before anything else. Docker may signal that loss with the message `bind source path does not exist`. With both conditions handled, go on to the renewal itself.